**Comparing how two runs unfolded in skill-creator**

To see how a winning run and a losing run proceeded step by step, the skill-creator plugin (anthropics/claude-plugins-official) provides a one-string summary of each in the post-hoc analyzer's `analysis.json`. In the schema's sample both runs begin by reading the skill, then diverge, with arrows marking the order:

```
Read skill -> Followed 5-step process -> Used validation script
Read skill -> Unclear on approach -> Tried 3 different methods
```

The first chain is the value of `winner_execution_pattern` and the second is the value of `loser_execution_pattern`. Both fields sit inside the `transcript_insights` object.